Tidying a captured system prompt or trimming an old message before resending it would alter the very content that the Claude API's preserved-thinking check compares with each replayed `thinking` block. A test replay may adjust `tool_choice`, `stream`, `max_tokens` and the thinking configuration, and it adds `block_binding` with the `thinking-binding-controls-2026-08-01` beta header. Those fields lie outside the compared prefix. What must remain identical to production is the prefix itself: `system`, `tools` and `messages`.